**In Python, how do I separate "Claude answered with an error" from "I never got an answer"?**

The Claude Python SDK uses different classes. `APIStatusError` covers every error response, and also an error event in a stream. `APIConnectionError` covers any connection failure before a response arrives, client timeouts included. `APITimeoutError` singles out the client timeout, where the SDK stopped waiting, so list it first:

```python
try:
    send_request()  # your Claude API call
except anthropic.APITimeoutError:
    ...  # the SDK stopped waiting
except anthropic.APIConnectionError:
    ...  # no response arrived
except anthropic.APIStatusError as e:
    if e.status_code == 402:
        ...  # billing problem
```

As the last branch shows, a status without a dedicated class, such as 402, is identified by comparing `status_code` on `APIStatusError`.